To show a user the agent's report on a deploy, a Python client watches the session event stream for the agent's replies, walks through each reply's content blocks, and prints only the text blocks:

```python
match event.type:
    case "agent.message":
        for block in event.content:
            if block.type == "text":
                print(block.text)
```

This `match` runs inside the `for event in stream:` loop. In Claude Managed Agents, which is in beta under `managed-agents-2026-04-01`, those replies arrive under the event type `agent.message`.